**Can Binder Gauntlet predict pharmacokinetics from my binder's sequence?**

It doesn't attempt that, and the skill explicitly tells Claude: "Do not claim a sequence-derived PK." What the Binder Gauntlet developability checks (anthropics/life-sciences) call for is a PK note based on format. Claude states the intended use of the design, which may be a bare binder, an Fc fusion, an albumin-binder fusion, a multimer or an imaging tracer, and then gives the half-life class that this format implies. For example, a note for a planned Fc fusion would name that format and give its class as days to weeks.